**Worked example: scoring a research agent's requirements for Claude Mythos 5.2**

A team plans an agent that swaps its tool set partway through a conversation, drives the team's own browser through SDK classes, and counts tokens before large requests. The team would like to run Claude Mythos 5.2 on Amazon Bedrock.

Claude features vary across five platforms: the first-party Claude API, Claude Platform on AWS, Amazon Bedrock, Google Cloud Vertex AI and Microsoft Foundry. On each, a feature is GA, beta, not supported, or unconfirmed. The team therefore checks each requirement against its platform and model before writing code.

| Requirement | Finding for Claude Mythos 5.2 on Bedrock |
|---|---|
| Mid-conversation tool changes | Not listed in Anthropic's docs; do not count on it |
| Fallback credit | Not listed; do not count on it |
| SDK classes connecting browser use to your own browser | Not listed; do not count on them |
| SDK classes connecting computer use to your own desktop | Not listed; do not count on them |
| Token counting | Unconfirmed |

The token counting row surprises one engineer, because the feature is GA on Bedrock in general. For this model it has simply not been verified in either direction. Switching to Claude Fable 5.2 would change nothing, since every row reads the same for it on Bedrock.

Two of the agent's core behaviors, tool changes and browser control, rest on features that cannot be relied on here. The standard choices for a missing feature are the first-party Claude API surface or a different approach. The team sketches a different approach for tools, which is a fixed tool set declared at the start, and opens a separate check of the first-party Claude API for the browser work.